**The eval-versus-production diff**

An eval-versus-production diff lines up an eval's configuration against what a Claude API application actually ships. Five things are compared: the system prompt, the tool definitions, the model version, the sampling parameters, and the scaffolding. They should match. A companion rule applies to the runner itself, which must call the app's real entry point. If the runner re-implements the call, it measures a different setup and gives no sign of doing so.